A smoke test for a language-tutoring app needs any one agent's identifier. Its author lists all the agents and chops the output with `| head -1`.

The Anthropic CLI has a flag for this. `--max-items N` bounds the result set of an `ant` list command, so the pipe to `head` can go. To capture the ID of the first agent among the team's Claude Managed Agents:

```sh
FIRST=$(ant beta:agents list --transform id -r --max-items 1)
```

`--transform id -r` reduces each result to a bare ID on its own line, and `--max-items 1` stops the list at one result. The similar-looking `--limit` flag is no substitute. List endpoints in `ant` paginate automatically, and `--limit` only sets the server page size, while `--max-items` caps the total number of results.